**Worked example: tracing a one-shot TypeScript entrypoint in the Claude Agent SDK**

A translation service starts a fresh container for each document. This is the ephemeral session pattern, where a container serves one task and is then destroyed. Its entrypoint is `entrypoint.mts`:

```typescript
import { query } from "@anthropic-ai/claude-agent-sdk";

const prompt = process.env.TASK_PROMPT!;
try {
  for await (const message of query({ prompt, options: { maxTurns: 20 } })) {
    console.log(message);
  }
} catch (error) {
  console.error(error);
}
```

The `for await` loop is at the top level of the file, which explains the `.mts` extension. Setting `"type": "module"` in `package.json` is the other way to permit top-level `await`.

**Startup.** The script takes its task from the `TASK_PROMPT` environment variable. Calling `query()` makes the SDK spawn a separate `claude` CLI process and communicate with it over stdio. Inside the container, that subprocess writes to local disk and makes HTTPS calls to api.anthropic.com. The loop prints each message as it arrives.

**Run A, a short document.** The task completes before the 20-turn limit set by `maxTurns`. The printed messages include a result message with `subtype` `success`, and the script exits.

**Run B, a long document.** The task hits the 20-turn limit. The loop first receives a result message whose `subtype` is `error_max_turns` and prints it. After yielding that message, `query()` raises an error, which lands in the `catch` block. The `try` wrapper is what lets the container exit cleanly in this run.